The `zoom-meeting-sdk-web` skill belongs to the partner-built Zoom plugin in the anthropics/knowledge-work-plugins GitHub repository. It covers embedding Zoom meetings in web applications with the Zoom Meeting SDK for Web, which offers two integration options: Client View (full-page) and Component View (embeddable). Under the label "CRITICAL DIFFERENCE", the skill warns that these views are two completely different APIs with different patterns. Its comparison table lists differences in the main object, API style, UI, password parameter, event handling, npm import and CDN file.